**Is Anthropic SDK tracing limited to the Claude API?**

*We reach Claude through cloud providers rather than directly. Does OpenTelemetry tracing in the Anthropic SDK work there, or is it a beta for the first-party API only?*

It isn't limited to the first-party API, and it isn't a beta. OpenTelemetry tracing with the Anthropic SDK, which emits spans for the SDK's requests and for the tool uses that its tool runner runs, is stable on each of these platforms:

- Claude API
- Amazon Bedrock
- Amazon Bedrock (bedrock-runtime)
- Claude Platform on AWS
- Claude Models on Google Cloud (Anthropic managed)
- Claude Models on Google Cloud (Google managed)
- Microsoft Foundry

Both Google Cloud offerings are covered, whether Anthropic or Google manages the models.